Real outcomes, measured by running the real entry point (the function, endpoint or script that serves the flow), are what an eval of a Claude app should prefer whenever possible. Stubbing tools is the exception, kept for runs that would be unsafe or irreproducible. That covers tools with real-world side effects, such as sending emails, writing to databases or deleting files, and tools that depend on live external state which has since changed.